The ads-drop-diagnosis skill belongs to Google Ads and Meta Ads Skills, a Claude marketplace plugin from PaidSync.ai. Its listed function is to explain why ad results dropped or why cost per result rose. It accepts either day-by-day exports or two-period exports from Google Ads, Microsoft, Meta or LinkedIn. The listing suggests using it for prompts such as "why did results drop" or "CPA went up".